**Context editing is a token-trimming tool, so turning it on has to lower my Claude bill. Correct?**

The measurements say otherwise. Context editing belongs to token hygiene, the group of Claude Platform techniques for trimming unneeded tokens, and token hygiene as a whole counts as a way to cut spend without hurting quality. Context editing is a noted caveat within that group.

Anthropic measured it on two runs. On the short one, it cost more than it saved. On the long one, it made no difference. So don't count on it as an automatic saving: compare your cost with and without it on your own tasks. Prompt caching is the lever to enable first, since it was usually the largest in Anthropic's results.